A nightly job at a property-management firm starts agents that sort maintenance requests. The developer has obtained a token from the company's login provider and needs to know where it goes in the request, and how to confirm that the server really accepted it as that service.

With single sign-on configured on a self-hosted Claude Managed Agents server, the OpenID Connect (OIDC) token travels in this header:

```
Authorization: Bearer <token>
```

It works on any route that accepts the server API key, the shared key that the server takes by default.

Confirmation is in the server log. For every request that a token authenticated, the server records three things: `auth=oidc`, the `name` of the issuer entry under `auth.issuers` in the settings file, and the caller's subject, shown as `sub=`. The developer sends one request and looks for those values.